**Promotion won't unlock more models**

A policy analyst at a city budget office keeps running out of usage and wants a Claude model that a teammate can pick but she can't. Her manager suggests making her an admin, assuming admins get more of everything.

In Claude for Government that would not help. A **role** decides only what a person can do in the admin portal, such as managing users and settings. It has no bearing on which Claude models someone can use or how much they can use them. Both of those come from the person's **seat tier**. The right fix is for an organization owner to open the **Users** page and choose a different tier in the **Seat tier** dropdown on her card, leaving her role as User.